Clustering by argument is how Claude groups papers when it maps the debate in a literature review. Papers land together because they make compatible claims, not because they share keywords. The resulting inline map is a picture of the debate instead of a keyword tree. One consequence is that two papers about the same subject can end up in opposite camps, and seeing that split is exactly what the map is for.